**Timely, independent safety monitoring by one individual**

Providing safety monitoring that is both independent and timely can be the primary responsibility of a single person in a clinical trial. That person may be a physician, a nurse or another individual, as long as they have relevant expertise. The protocol template for Phase 2 and 3 trials that accompanies the clinical-trial-protocol skill in Anthropic's anthropics/healthcare repository calls this role the Independent Safety Monitor, abbreviated ISM.